# Decision Guide: Which AI Fluency Conversation to Start

Claude Academy's framework for AI-fluent organizations has three levers: mindsets, skills and access. It offers one conversation starter for each. Spend a few private minutes thinking about a single team, then use what you notice to choose one.

**Choose mindsets if you wonder whether the team experiments.** Mindsets are people's beliefs about AI's abilities, its limits and its place in their work. Those beliefs shape whether people try things, and understanding them tells you where to focus your efforts. Bring the framework's mindsets to a team meeting and discuss which ones are most important to the team's work.

**Choose skills if you wonder how far the team gets on difficult work.** Skills are the ability to finish complex tasks with AI, and the visible sign is task success, or how often the task comes out right. Ask people to name the hardest task they can complete with AI and to explain how they do it. Listen for three habits that raise task success as a person learns them: managing context, using skills for repeatable tasks, and automating the right things.

**Choose access if you wonder what the team is able to use.** Access covers everything from the available models to the features the organization has turned on. Check what information your AI tools can reach. Of the three levers, this is the one an organization controls most directly, and a gap here cannot be made up through mindsets or skills.